**One preferred format for model capabilities and slash commands**

Whether a Claude Code plugin author is adding something the model should invoke or a slash command the user should type, the preferred format is the same. The author makes a subdirectory and writes a `SKILL.md` file inside it. Anthropic's example-plugin README, in the claude-plugins-official repository, recommends this approach for both cases and calls the resulting units skills, stored under the plugin's `skills/` directory.